JSON outputs on the Claude API are requested through one field, `output_config.format`. The field carries `type: "json_schema"` together with a `schema` describing the wanted structure. The JSON that results is found in the text content block of the response. SDK helpers can set the field on the developer's behalf and parse the response into the developer's own type.

```json
"output_config": {
  "format": {
    "type": "json_schema",
    "schema": {
      "type": "object",
      "properties": {"plan_interest": {"type": "string"}},
      "required": ["plan_interest"],
      "additionalProperties": false
    }
  }
}
```